**Writing theme colors into a generated deck**

A structured deck, one that relies on a theme, layouts, placeholders and sections, needs its theme colors and theme name stored in the file. In Anthropic's `pptx` skill (anthropics/skills on GitHub) this happens as a step after `pres.writeFile()` has saved the deck, and the name is escaped for XML on the way in. The step can run inside the Node script as `await applyTheme("deck.pptx", THEME)` or from a shell. Both forms come from `scripts/apply_theme.js`.

```
node scripts/apply_theme.js deck.pptx theme.json
```